**I wrote a helper that attaches `input_examples` to everything in my `tools` list. Any reason not to?**

Yes: support isn't universal. User-defined tools, the ones you describe with your own `name`, `description` and `input_schema`, accept `input_examples`, the optional array of sample inputs. Anthropic-schema client tools are different. These are tools such as bash and the text editor, declared by a date-versioned `type`, and only some tools in that group take the field.

Have the helper apply examples to your user-defined tools, and look up the rest before adding any. The Claude tool reference has a Tool definition properties table whose `input_examples` row shows which kinds of tools accept the field.